**Telling what started each turn**

Logs from Yusuf's long-running research agent show turns at hours when nobody was typing. He has been comparing timestamps with his chat history to guess which turns a person began.

The TypeScript Agent SDK records this directly. `SDKMessageOrigin` is the provenance of a user-role message, and it appears as `origin` on `SDKUserMessage`. Its `kind` is one of `human`, `channel`, `peer`, `task-notification`, `coordinator`, `auto-continuation` or `unclassified`.

For logging per turn, the better place to look is the result. The `SDKResultMessage` for a turn carries the `origin` that Claude Code assigned, so an application can tell what triggered that turn. Yusuf writes the result's `origin.kind` into each log line. A finished background task then shows up as `task-notification`, and a message from another of his Claude Code sessions shows up as `peer`.